A release manager on Windows with Git Bash installed denies `Bash(git push *)` in Claude Code, but he still needs Claude to run his PowerShell packaging scripts. A Bash deny rule on that setup switches off the PowerShell tool for the session, so he has to keep it on explicitly.

He has two ways to do so. One is to set `CLAUDE_CODE_USE_POWERSHELL_TOOL=1` in his environment or in the `env` block of a settings file. The other is to add a scoped `PowerShell` permission rule to a settings file, such as this deny rule:

```
PowerShell(git push *)
```

The second route suits his goal. His Bash rule places no limit on commands that Claude runs in PowerShell, so with the variable alone, a push from PowerShell would not be covered by it.